**Authorization service, header and telemetry updates for 0.20.0**

Your own authorization service needs updated rules, along with updated settings, when you upgrade self-hosted Claude Managed Agents to 0.20.0. Otherwise the server doesn't start, or the rules allow more than you intend. Deployments that use `inference.headers`, exported traces or `OTEL_LOGS_EXPORTER` must check their headers and telemetry as well. Without that check, the server might not start, might export its log, or might have MCP and model calls rejected.